`max_items` is an optional numeric argument of the `anthropic_beta_tunnel_certificates` data source, which the Anthropic Terraform provider uses to list the certificates registered against a tunnel. It sets the maximum number of items to fetch. When it is unset, or set to 0, all items are fetched. This block fetches at most 10 certificates:

```hcl
data "anthropic_beta_tunnel_certificates" "example" {
  tunnel_id = "tnl_..."
  max_items = 10
}
```